**Q: I have an idea for a small web app but I've never written code. If I use the Floot plugin with Claude, what do I actually have to do to get it on the internet?**

Your part starts with describing the app you want. Floot's listing in the Claude marketplace says that Claude then writes the code in a Floot project, which is where the app is built, and puts it online as a web app at its own address. The listing puts it this way: "Describe what you want, and Claude writes the code in a Floot project and puts it online as a web app at its own address." Floot also says that a live preview updates while Claude works, and that you publish once it looks right.